**Q: Claude API, listing a telemetry destination's workspaces: oldest entry comes first, right?**

No, the order is the reverse. List Telemetry Destination Workspaces, one of the Claude API's beta organization endpoints, lists the workspaces on a destination's workspace list newest entry first. The most recent entry on the list appears at the top, and older entries follow it.

The operation is a GET request whose path identifies the telemetry destination:

```
GET /v1/organizations/telemetry_destinations/{destination_id}/workspaces
```

Replace `{destination_id}` with the ID of the destination whose workspace list you want to read. This path has no workspace ID in it, unlike the paths for adding or removing a single workspace.